**Checking on Claude Code cloud sessions from a phone**

*Can I watch my cloud session from my phone? What's the quickest way to get the app if I'm in the terminal?*

Yes. Install the Claude mobile app, available for iOS and Android, to monitor Claude Code cloud sessions from your phone. Sessions persist across devices, so a task you start on a laptop can be reviewed on the phone later.

From the Claude Code CLI, type:

```text
/mobile
```

The command shows a QR code for claude.ai/mobile. That address opens the right app store for your phone.